**stdio servers in the MCP Inspector**

stdio servers are Model Context Protocol servers that the MCP Inspector (v2) starts as processes. They run as you, under the same user as the Inspector. The consequence is a shared view of the machine: anything the Inspector is able to read, a server that it launches can usually read as well.